A logistics firm's IT lead, Dana, wants dispatchers to stop opening company Claude chats in the apps on their phones. So far her only tool has been a reminder in the staff newsletter. Claude has an organization setting for this, called Mobile app restriction, which decides whether members may use Claude Mobile apps with their work account. Owners and Primary Owners can change it, and so can users in custom roles with Owner access.

Both Team and Enterprise plans include the setting. Dana's firm is on Team, so whatever she picks has to cover the whole organization. Restricting by role, which would let her single out the dispatchers, is offered only on Enterprise plans.